Li et al. published DeepResearch Bench II in 2026 (arXiv:2601.08536) as a test of deep research agents. It contains 132 research tasks in 22 domains, and each answer is graded against binary rubrics derived from expert work. When Anthropic used it on November 3, 2026, to weigh cost against quality for Claude models, it did not run the full set. It chose 50 tasks drawn from all of the benchmark's themes, half in English and half in Chinese. Each task got one attempt, and each setting of model and effort level was run 3 times.